**I ran a big job two hours ago and the new analytics endpoint doesn't show it. The old report would have by now. What gives?**

The two APIs update on different schedules. Usage data in the legacy Usage and Cost API typically appears within about 30 minutes, and its cost data is daily. The beta Usage and Cost Analytics API typically refreshes within 4 hours of the underlying usage, with 24 hours as the longer case, so a two-hour-old job being absent is normal. The response's `data_refreshed_at` tells you the time after which usage is missing or partial.

Once the job appears, its figures may still be revised. Values can change later, and no fixed date exists after which a month's numbers are final.